Whether to rerun a failed Terraform apply is the question facing a developer at a music-lesson marketplace who is creating an S3 bucket for Enterprise Frontier Safeguards (EFS, in beta) customer-owned storage on Claude Platform. It depends on the failure.

- **The first apply stopped partway.** Run the same apply again, and it creates what's missing.
- **Another AWS account has a bucket with that name.** Terraform creates nothing, and retrying won't help. Delete the storage destination (the bucket's entry in the Claude Console), connect a new one with a different bucket name, and apply using the commands the **Connect storage** dialog gives for the new destination.
- **Your own AWS account has the bucket from an earlier apply.** Keep the name. Either restore the folder's state or run `terraform import`.